A startup building a technical-briefing product for readers on the US West Coast has four wishes: search only two trusted sites, give searches a rough location, never read an advertising host, and keep long pages from flooding the agent's context.

All four fit in one toolset entry in Claude Managed Agents:

```json
{
  "type": "agent_toolset_20260401",
  "default_config": { "permission_policy": { "type": "auto" } },
  "configs": [
    {
      "type": "web_search",
      "name": "web_search",
      "enabled": true,
      "allowed_domains": ["docs.example.com", "arxiv.org"],
      "user_location": { "type": "approximate", "country": "US", "timezone": "America/Los_Angeles" }
    },
    {
      "type": "web_fetch",
      "name": "web_fetch",
      "enabled": true,
      "blocked_domains": ["ads.example.com"],
      "max_content_tokens": 50000
    }
  ]
}
```

The `web_search` entry limits results to the two hosts through `allowed_domains` and supplies the location through `user_location`. The `web_fetch` entry excludes one host with `blocked_domains` and caps fetched text at 50000 tokens with `max_content_tokens`. The `default_config` block makes `auto` the toolset's permission policy.